**Create prints JSON, retrieve opens an explorer**

Creating an agent (a beta resource) with the Claude API's `ant` CLI prints indented JSON, yet retrieving that agent in the same terminal launches the interactive explorer, a browsable view of the response. The difference is by design. Create and modify commands start from the `auto` format, while list and retrieve commands use the explorer on a terminal and switch to indented JSON once piped. To see JSON from a retrieve without piping it, set the `--format` flag:

```bash
ant beta:agents retrieve --agent-id agent_01... --format json
```